Suppose a contractor belongs to three workspaces in a Claude Console organization, and a script sends three requests to remove them when the engagement ends. If two succeed and one fails, the contractor is still a member of the third workspace. A failed removal leaves access in place, so offboarding code built on the Claude Admin API should confirm success for every request that removes access instead of assuming that a sent request did its job.